At a manufacturing plant, Kwame maintains a help tool for technicians. Machine faults arrive in endless variety, and his attempts to script a fixed sequence of checks keep failing because the next check depends on what the last one revealed. He can offer a few basic abilities, such as searching manuals and reading fault logs, but not a route through them.

An agent architecture matches this situation. In an agent, Claude is given a set of basic tools and is expected to formulate a plan for using them to complete a task. It does not follow a predetermined path and instead works out creatively how to handle challenges. Kwame supplies the manual search and log reader as tools and lets Claude decide their use. He accepts that agents complete tasks successfully less often than workflows, which are predefined series of calls.